**Why Agent SDK events name the service instead of the end user**

A product built on the Claude Agent SDK may handle requests from many people through a single deployment, yet its exported OpenTelemetry events point to the service's own credential. The cause lies in how the underlying Claude Code CLI labels data: each event is stamped according to whichever credential made the call to Anthropic. These labels are called identity attributes. Since they follow the credential, the person on whose behalf a tool ran stays invisible in them, and the application must supply end-user identity through `OTEL_RESOURCE_ATTRIBUTES`.